**Quick one: can the Claude Admin API demote or remove an admin?**

Yes, in most Claude Console organizations. The January 7, 2027 release gave the Admin API the ability to manage admins there. Requests to remove an admin or change an admin's role used to fail, and from that date they can succeed.

This matters most for automation that nobody has looked at lately. Suppose a script mirrors members from your identity directory into Claude Console, and the directory lists one of your admins under a lower role or leaves them out. Before the change, the resulting role change or removal request failed. Now it can go through. Check exactly what such a sync sends for your admins.